An engineering manager has forty developers using Claude Code on Microsoft Foundry. She sees one total at the end of the month, but she wants to know which developer and which team the spending came from, and she wants a spending ceiling in dollars.

According to Anthropic's page for the webinar "Claude in Microsoft Foundry: control the cost, prove the value," scheduled for November 12, 2026, the Claude apps Gateway addresses this. It works alongside an organization's existing Azure controls for access, usage limits, and visibility, and it adds three things for developer tools such as Claude Code running on Foundry: per-user identity, dollar caps, and team attribution. Those three additions line up with her questions about individual users, spending limits, and which team each cost belongs to.